Stage lighting technicians need fixture specifications, which one rental house keeps under `stagegear.example/specs`. The developer of their Managed Agents helper would like it to open pages in that folder and nothing else on the site, so the full address goes into the permitted list.

Web domain restrictions are the right feature, but that entry needs changing. In Managed Agents (Beta, header `managed-agents-2026-04-01`), domains listed for the `web_fetch` tool cannot include a path. The `web_fetch` entry of the agent toolset takes the host alone:

```json
"allowed_domains": ["stagegear.example"]
```

The restriction then applies to the host, not to the `/specs` folder. This no-path rule is stated for `web_fetch` domains, whether they appear in `allowed_domains` or `blocked_domains`. It differs from how the Messages API handles domain lists, so `web_fetch` entries copied from a Messages API request should have any paths stripped first.